**Q: My tab is called "Assumptions Inputs". I believe the space means I need quotes around the name when another sheet refers to it. Is that correct?**

That is correct. Among its gotchas for the Python library openpyxl, Anthropic's xlsx skill says that a sheet name containing a space must be quoted in a cross-sheet reference, meaning a formula that points to a cell on a different tab. The skill's own example uses single quotes around that same name:

```
='Assumptions Inputs'!$B$5
```

If the quotes are left off, the reference evaluates to `#VALUE!` instead of returning the contents of cell `B5`.